The 2026 State of AI Agents Report argues that research and reporting is a high-leverage starting point for AI agents, since this work spans every function and level of an organization. According to the report, organizations that successfully implement agents for research and analysis can establish governance frameworks, build internal expertise and demonstrate return on investment (ROI). It says these results accelerate adoption for higher-stakes use cases such as financial planning or supply chain decisions.